# Troubleshooting: Revoking a Claude API Key

These entries cover the Claude API's Revoke API Key endpoint, `POST /v1/organizations/api_keys/{api_key_id}/revoke`, which permanently turns off an API key.

## The revoke call returned a 5xx error

A status code in the 500 range does not confirm the revocation. The API key might still work after such a response. Send the revoke request again.

## The revoke call returned HTTP 403

Two error codes are specific to this endpoint, and both arrive with status 403:

- `api_key_requester_unconfirmed`
- `sandbox_egress_restricted`

Since they share a status, the status line can't tell them apart. Open the response body and read the value at `error.details.error_code`, which is where these codes appear. With the body saved to `response.json`, one command extracts it:

```bash
jq -r '.error.details.error_code' response.json
```

## The error matches neither of those codes

The two codes above are not the full list of possible failures. Any method of the Claude API can also return the general HTTP errors, and this endpoint is no exception.

## An application's requests are refused after a revocation

This is the expected effect if the application was using the revoked key. Revoking changes the key's `status` to `archived`, and requests made with it are refused from then on.

## The wrong key was revoked

The key can't be switched back on, because revocation can't be undone. It stays `archived`, so whatever depended on it needs a different API key.